A website that compares AI coding tools has a column headed "HIPAA eligible," and its developer fills in one row per capability. She has marked Claude Managed Agents as not eligible, but she left the row for cloning repositories and opening pull requests blank, guessing that an ability that touches only code might be rated separately.

That row is GitHub access in Claude Managed Agents, the beta feature that mounts a GitHub repository in a session sandbox and connects the agent to the GitHub MCP server. It has no separate rating. Managed Agents is not eligible for HIPAA, and that status applies to all of its sub-features, so GitHub access is not eligible either. The correct cell value is "Not eligible." The applicable endpoints are `/v1/agents`, `/v1/sessions` and `/v1/environments`, and the feature requires the `managed-agents-2026-04-01` beta header.